**Decision guide: which cell to run next when cutting Claude costs with an eval**

Use this guide when searching a grid of Claude model tiers and effort levels for the cheapest cell that clears a pre-registered quality floor. The incumbent is the recorded passing cell. The evidence cited comes from replays of two measured migrations.

**You have run nothing yet.** Probe the entry cell: the highest cost-plausible new-generation tier at low effort. This one bounded run tells you the regime, and with it whether upgrading the model works as a cost lever or a quality lever. The ordinary-workload eval passed here, and the frontier-hard eval failed the floor.

**A lower tier failed and the prompt still carries leftovers from the old model.** Treat the fail as provisional. On the ordinary workload, such cruft sank the lower tier at low effort, and a re-probe with a clean prompt reversed the result.

**A medium-effort cell has become incumbent.** Drop a tier and begin at low effort again. On the frontier-hard eval that means the mid tier's low cell, followed on a fail by its medium cell. Being cheaper does not make a cell adequate: the measured mid-tier medium cell undercut the incumbent on cost and still failed badly.

**The next cell projects above the incumbent's cost.** Skip it, since a pass there could not beat what you have. The walk leaves the frontier-hard mid tier's high-effort cell unrun, while the real program spent money to learn it was more expensive than the incumbent. Pruning is a deferral, so re-admit a cell if cost projections are recalibrated.